A theater's stage-management helper needs access to the company's cue-sheet conventions. Its developer is designing a small service to hand those documents to `claude-haiku-4-5-20251001` on request and is unsure what interface the model would need to fetch them.

Agent Skills supply the mechanism with ordinary files. A Skill exists as a directory on a virtual machine, inside a code execution environment that gives Claude filesystem access, bash commands and code execution. Claude works with the directory using the same bash commands a person would use to navigate files on a computer. For a Skill named `pdf-processing`, loading the instructions looks like this:

```bash
cat pdf-processing/SKILL.md
```

The developer's task is to arrange the conventions in a folder with a `SKILL.md`. On the Messages API, Skills run in the code execution tool's container, so the request includes that tool and lists each Skill's `type` and `skill_id` in `container.skills`.